Once an upload to the Files API has returned an `id`, that value is what a Claude API request uses to have the file cited. The Python SDK call below assumes `file_id` holds it, and it works the same way whether the upload was a PDF or a plain text file.

```python
client = anthropic.Anthropic()

cited_response = client.messages.create(
    model="claude-opus-5-6",
    max_tokens=1024,
    messages=[
        {
            "role": "user",
            "content": [
                {
                    "type": "document",
                    "source": {"type": "file", "file_id": file_id},
                    "title": "Document Title",
                    "citations": {"enabled": True},
                },
                {"type": "text", "text": "Summarize this document."},
            ],
        }
    ],
)
```

The reference is made through the `file` source type.